**Q: Automatic caching in the Ruby SDK: which version? Same one as the 1 hour cache?**

No, they are different releases. The Anthropic Ruby SDK added top-level cache control, also called automatic caching, in version 1.23.0 on 2026-02-19. The 1 hour TTL (time to live) for cache control came about six months earlier: version 1.7.0, released on 2025-08-13, made it generally available. A Ruby project on a release between 1.7.0 and 1.22.0 therefore has the generally available 1 hour TTL but predates top-level cache control. To have both, use 1.23.0 or later.